**Q: Our CI containers run Claude Code, and they keep picking up the skills our admins installed machine-wide. Can a job opt out of those?**

Yes. Set the environment variable `CLAUDE_CODE_DISABLE_POLICY_SKILLS` to `1`, and Claude Code skips loading skills from the system-wide managed skills directory. That directory holds operator-provisioned skills, and the variable is meant for container or CI sessions that should not load them.

On macOS, Linux or WSL, export it before launching `claude`:

```bash
export CLAUDE_CODE_DISABLE_POLICY_SKILLS=1
claude
```

A variable exported in a shell lasts for that terminal session only, so set it in each environment where Claude Code starts.